The Activity Feed, part of Anthropic's Compliance API, has two gaps in its coverage of the Claude Files API. First, list requests and metadata lookups are never recorded; the feed tracks uploads, content downloads and deletions only. Second, any operation performed while the Compliance API is off goes unrecorded, and there is no way to recover those records afterward. For that reason the Compliance API must be on before you depend on the feed as an audit trail.